The PHI confirmation in the Verification Portal (portal.anthropic.com) states that an organization doesn't process protected health information (PHI). Making it rules out HIPAA readiness for that organization, and it is among the choices that are hard or impossible to reverse. It matters for Enterprise Frontier Safeguards (EFS) on Claude Platform because an organization that processes PHI doesn't get EFS. A company whose customers' traffic includes PHI should plan how to split that traffic before accepting the EFS terms.